Henrik manages a landscape design studio that uses Claude on the Team plan. He uploaded a plant-selection plugin for his staff in spring and now has an improved build. He also has an old quoting skill, uploaded long ago, that nobody needs.

Both jobs happen in the same menu in Claude's **Organization settings**. As an Owner, Henrik goes to the **Inventory** tab of **Plugins & skills**, or to the **Plugins** page. For the plant plugin, he opens the item's menu and selects **Upload new version**, which adds the build as another version of the existing item. For the quoting skill, he opens its menu and uses the delete option there. These two actions apply to plugins and skills that the organization uploaded itself, on Team or Enterprise plans.